**Claude Opus 5.5 has fast mode on Google Cloud, doesn't it? We're on the Google managed offering.**

Two Google Cloud platforms exist, and yours doesn't list that model. On Claude Models on Google Cloud (Google managed), fast mode, the faster inference option requested with `speed: "fast"`, is available in the Messages API for Claude Fable 5.2, Claude Mythos 5.2, and Claude Opus 5.6. Claude Opus 5.5 is not among them, and Managed Agents is not listed for fast mode there either.

Fast mode for Claude Opus 5.5 is available on the other platform, Claude Models on Google Cloud (Anthropic managed). To stay on the Google managed platform with an Opus model at fast speed, use Claude Opus 5.6. Google Cloud sets the fast mode prices on that platform.